**In the Claude Code VS Code extension, can I keep the Claude in Chrome instructions out of my session's messages without losing the browser tools?**

You can, with `CLAUDE_CODE_DISABLE_CFC_PROMPT`. Version 2.1.314, released October 30, 2026, widened what this variable does in the VS Code extension: it was changed to also stop the extension from adding the Claude in Chrome instructions to a session's messages. Browser access is not removed by it. The browser tools remain available in the session, and only the added instructions are left out.